Newsletter editor Farah finds that her agent's summaries pass their grading while still burying the main point. She wants stricter grading criteria, and she worries that every tweak will leave her with another version of the agent to track.

In Claude Managed Agents, that depends on what she changes. An outcome is a self-grading stop condition, and its rubric holds the criteria the work is graded against. Sharpening the rubric means editing it and kicking off again, with no agent version bump. Changing the prompt or the tools is different: those belong to the agent's versioned configuration, so the change is an agent update that creates a new version.

Farah can therefore tighten the rubric and rerun as often as she likes on the same agent version. The design notes in cma-primitives.md, for the launch-your-agent skill, call this iteration "cheap & version-safe."